For code comments there is `comment-analyzer`, and for test coverage there is `pr-test-analyzer`. Error handling goes to `silent-failure-hunter`, while the design of types goes to `type-design-analyzer`. General review against project guidelines is the job of `code-reviewer`, and simplification and refactoring belong to `code-simplifier`. These six agents make up the full set bundled in the PR Review Toolkit, a pull request review plugin in Anthropic's `claude-plugins-official` GitHub repository.